Explainability score is a success criterion for support ticket routing with Claude that evaluates the explanations Claude gives for its routing decisions. It considers both their quality and their relevance. Human raters can score each explanation on a scale, with 1–5 as one example, and the goal is an average of 4 or higher.